A hillclimb eval run on Claude Platform may have grades but no declared list of metrics. The report can still be built, because the keys found under `grade` are combined into one union and that union becomes the set of metrics. The component doing this is the built-in adapter, `adapter.load()`, and the inference applies when the input file `_state.json` omits its `metrics` field.